**The Artifact tool** in Claude Code was affected by two changes in version 2.1.274. In local sessions, artifact watching no longer starts a turn when a new version is published elsewhere; Claude learns of that version from a later Artifact tool result. Artifact publishing also changed: a publish built on an older version is stopped before it is sent, and the newer page is supplied to merge.